Dana runs operations at a small logistics firm and is tired of explaining her team, her projects and her company's jargon every time she opens an AI assistant. She wants help that already knows the context.

The productivity plugin in Anthropic's knowledge-work-plugins GitHub repository addresses this. It provides three things: task management, workplace memory and a visual dashboard. Its README says Claude "learns your people, projects, and terminology so it can act like a colleague, not a chatbot."

The plugin is primarily designed for Cowork, Anthropic's agentic desktop application, so that is its main home if Dana works there. It also works in Claude Code, which suits her colleague in IT who already uses that tool.